**Glossary: terms a client meets in an async tools session**

These entries describe Claude Managed Agents (beta) sessions created with async tools, the setting that lets an agent continue working while its tool calls are open.

**`agent.custom_tool_use`.** The event for a call to a tool that the client runs. When the call is allowed, the client starts the tool, goes on reading the event stream, and reports back once the tool completes.

**`user.custom_tool_result`.** The event that the client sends with a finished custom tool's result. For a custom call that needs confirmation, a result sent before the confirmation is rejected with a 400 error.

**`evaluated_permission`.** A field that can appear on `agent.tool_use`, `agent.mcp_tool_use` and `agent.custom_tool_use` events. The value `ask` means that the call must be reviewed. Java and PHP spell the field `evaluatedPermission`; C# and Go spell it `EvaluatedPermission`.

**`user.tool_confirmation`.** The event that carries the decision on an `ask` call. The client doesn't stop reading the stream during the review.

**`requires_action`.** A reason shown with `session.status_idle`. It can appear while the client's tool is still busy, simply because nothing else in the session is running.

**`event_ids`.** The list on such an idle event, holding the ID of the call's event. One call can show up in more than one idle event. A client runs each call a single time and can ignore an idle event whose call it has already started.

**Closed call.** A call that the server ends while the client's code is running it, for example at an interrupt. The code isn't stopped by this, and a self-hosted worker can still run the call as well. The server ignores the result that the client sends for it, so the client watches for the error result that the server writes.